**Claude Code 2.1.144: stream stall recovery and MCP startup**

Claude Code 2.1.144 improved two sources of delay. For the rare case where a stream stalls before the response begins, it retries streaming once instead of falling back to a slower non-streaming request. For SDK and headless use, the pre-wait for MCP servers overlaps startup instead of blocking before the first turn, which is up to 2s faster with slow MCP servers.